Ten minutes before a demo, a solutions engineer watches her Admin turn on 30-day data retention for their Workspace in the Claude Console. Their Claude API organization uses zero data retention. She has two questions: how long until she can rely on the change, and whether this morning's test calls now fall under it.

On timing, the change applies to new requests right away, though in rare cases it can take up to an hour. If a request to a Covered Model such as Claude Fable 5.1, which requires 30-day retention, still returns the data retention error just after the switch, that delay may be the reason. As for the morning's calls, the change isn't retroactive. It applies only to requests sent after retention was turned on, so the earlier ones aren't covered by it.